**`deleted_credentials_unknown`**

`deleted_credentials_unknown` is a boolean on the `ccr_agent_proxy_profile_deleted` activity returned by the Claude Compliance API at `GET /v1/compliance/activities`. A true value says that the number of credentials deleted with a Claude Code agent proxy profile (a named bundle of access policy) could not be determined. In that case `deleted_credential_count` is 0 and no per-credential deletion activities were emitted, although the deletion may still have destroyed credentials. `deleted_destinations_unknown` and `deleted_rules_unknown` carry the same meaning for destinations and rules. An excerpt of such an activity:

```json
{
  "type": "ccr_agent_proxy_profile_deleted",
  "deleted_credential_count": 0,
  "deleted_credentials_unknown": true
}
```